The `tools` argument of `$client->messages->createStream(...)` passes an application's tools along with a streamed Claude API request in the Anthropic PHP SDK (named parameters, v0.5.0+). `MessageAccumulator`, which builds the final message from the events, parses the tool input that streams in. One warning applies: input that isn't valid JSON comes back empty, so the application validates it before running the tool.

```php
use Anthropic\Lib\Streaming\MessageAccumulator;

$stream = $client->messages->createStream(
    model: 'claude-opus-5-6',
    maxTokens: 64000,
    tools: $tools,
    messages: [['role' => 'user', 'content' => 'Check the stock level of item A-100']],
);

$accumulator = MessageAccumulator::forMessages();
foreach ($stream as $event) {
    $accumulator->accumulate($event);
}
```